# Troubleshooting directory provisioning in Claude for Government

These entries cover organizations whose members are provisioned from a directory. A *seat tier* is a named access level that sets models and usage limits, and a *reconciliation* is the pass that applies identity provider pushes to the user list.

**The Group mappings tab isn't in the admin portal.**
The tab is shown only when the tenant has automatic directory provisioning. Your tenant administrator has not connected a directory yet.

**The tab is there, but no groups have appeared.**
Have the tenant administrator assign groups to the Claude for Government application in the identity provider, then run a provisioning sync.

**A new person is in the directory but wasn't added.**
Check whether their mapped or marked tier is full, because provisioning doesn't add them yet in that case. An existing member whose mapped tier is full keeps their current tier or stays **Unassigned**. Both are retried at each full reconciliation, which changing seat allocations or mappings starts, and when the directory updates their entry.

**A tier or role set by hand changed back.**
Provisioning is the source of truth while it is connected. Values set manually on the **Users** page, **Unassigned** included, can be overwritten at the next reconciliation. Make the change in the directory or in group mappings to keep it.

**A user reactivated in the directory is still deactivated.**
The earlier directory deactivation deactivated the linked account and released its seat, which is what happens unless provisioning refuses a deactivation. Reactivation carries over only if a seat is free for that person. Free a seat for them, then deactivate and reactivate them in the directory.